**What happens to a Claude model's weights after retirement?**

*My lab runs comparative studies across Claude versions. I assumed Anthropic deletes old models. Does it recognize what that costs researchers?*

Anthropic has committed to long-term preservation of model weights, along with other measures meant to soften the impact of retirement. It also hopes to make past models publicly available again at some point. Until then, a retired Claude model can't be called, and requests to it fail.

The stated reason for deprecating and retiring models is capacity: it ensures room for new model releases. Anthropic names three downsides openly. Users who value a specific model must migrate to a new version, researchers lose access for ongoing and comparative studies, and retirement introduces risks related to safety and model welfare. Details are in Anthropic's "Commitments on Model Deprecation and Preservation."